**Putting the heaviest uncached input at the top of a report**

To see which workspaces send Claude the most input tokens that weren't cached, change the sort: pass `order_by=uncached_input_tokens` to `GET /v1/organizations/analytics/usage` in the Usage and Cost Analytics API (beta). Without that parameter the ranking follows `total_tokens`. The same token-count endpoint can also sort by `output_tokens`, `requests`, or `time`. Keep request-count rankings on this endpoint, because the cost endpoint's `order_by` takes only `amount`, `list_amount`, or `time`.